**A script's power equals its calls' credentials**

Whatever credential a tool call can use, the script making that call can act with. If the credential lets it confirm calls, the script can approve the very call that was waiting on you. In Claude Managed Agents sessions with async tools, where the agent runs its tool calls through scripts, two such credentials are a Developer API key and a Claude API access token, so keep both away from the agent. This applies to the beta under `managed-agents-2026-04-01`.